**Why one workspace won't take a budget**

A driving school's developer runs theory-quiz generation in the Default Workspace and a scheduling helper in a second workspace. The goal is a monthly ceiling on each.

With Claude Models on Google Cloud (Anthropic managed), the Anthropic-run Claude API reached through a Google Cloud project, limits lower than the usage tier's monthly spend cap are set in the Claude Console at `platform.claude.com/spending/spend-limits`:

* **One workspace:** Any workspace except the Default Workspace can have a limit. The scheduling helper qualifies. The quiz generator would have to move to another workspace.
* **The organization:** **Monthly spend limit** covers everything. Until it's set, it shows the tier's cap, or **No limit set** if the tier has none.

A limit needs at least one recipient for spend limit emails, and the Claude Console asks for one if none has been added. Recent usage can take a few hours to count, so billed requests can pass a limit.